**Q: Before I ship Claude Haiku 5.5 with Claude Opus 5.6 as its advisor, is there anything to check besides the pair being valid?**

Check data retention. Claude Opus 5.6 is a Covered Model, one of the models that require 30-day data retention unless your organization qualifies to use them with zero data retention. The requirement follows the model into the advisor role, so naming `claude-opus-5-6` in the beta advisor tool triggers it even though `claude-haiku-5-5` is the executor doing most of the generation.

The pairing itself is supported. But if your organization or workspace doesn't meet the retention requirement, the request fails. In that case `claude-opus-5-5` is the alternative: Claude Opus 5.5 isn't a Covered Model and can advise the same executors.